**Passing along a supplier's note in Claude Managed Agents**

Consider an application that receives a note from a supplier and hands it to its agent. The supplier's wording now sits inside a message that you sent, so you should tell the agent that a supplier wrote it. A label like that makes the hand-off safer without making it safe, because the `auto` policy may still read the note as an instruction from you. In Claude Managed Agents, which is in beta, the channel involved here is the `user.message` event.